Message threads, the append-only conversations of the Claude Messages API, support threshold compaction (beta, automatic summarization at a token trigger) in a single form. The `compact_20260112` edit must have `pause_after_compaction` set to `true` and must omit `instructions`, while `trigger` is optional. Anything else returns a 400 error. The form is available on the Claude API, Claude Platform on AWS, and Claude in Microsoft Foundry.

```json
{
  "type": "compact_20260112",
  "pause_after_compaction": true,
  "trigger": { "type": "input_tokens", "value": 100000 }
}
```